Two things decide where the cursor goes in a hover request from the beta browser toolset of the Claude API: the spot on the page and the tab. The spot may be given as a viewport coordinate or as an element reference, such as "ref_7" returned by an earlier `read_page` or `find` call. The tab may be left unspecified, in which case the active one applies. These correspond to the fields `target` (type `BetaBrowserClickTarget`) and `tab_id` (optional, string or null) of `BetaBrowserHoverInput`, the input of the `hover` action.

```json
{
  "target": { "type": "ref", "ref": "ref_7" }
}
```